**I'm about to answer a compliance review case through the Claude API for the first time. If I change my mind afterward, can I reopen it?**

You can't. The beta Respond to Review Case endpoint sends your conclusion on a review case, and a response closes that case. Once a case is closed, it can't be reopened, so settle your conclusion before making the call. The request is a POST with the case's ID in the path:

```
POST /v1/compliance/review/cases/{case_id}/respond
```

To look over the case before you respond, read it with `GET /v1/compliance/review/cases/{case_id}`.